Text blocks are the minimal citable unit of a `search_result`, the Claude Messages API block that supplies your own content for attribution. Their size therefore sets the citation boundaries available to supported models such as `claude-opus-5-6`. Several small blocks, each focused on one point, allow a citation to cover just the relevant block or range of blocks. One large block holding everything leaves a single possible boundary, so each citation of that search result returns the full text in `cited_text`. You control this when you build the `content` array.